Trying to be precise, the developer of a patent prior-art search tool wrote a loop that subtracts each response's tokens from the allowance, sends the smaller number on the next request, and resends the full conversation too. Since then, `claude-opus-5-6` has delivered its findings after examining only a few filings.

The loop is lowering `task_budget.remaining`, the optional carry-over field of task budgets (beta, header `task-budgets-2026-03-13`). Decrementing it while resending full history hands the model an under-reported budget. The countdown falls faster than it should, and the model finishes earlier than the budget actually allows. The recommended approach is a generous budget that the model self-regulates against, with no client-side mirroring of the countdown. Dropping `remaining` from these requests lets it default to `total`:

```python
output_config={"task_budget": {"type": "tokens", "total": 100000}}
```